Pinned messages saying "please don't touch Claude's settings" haven't worked at a parcel-locker startup. Colleagues still change them in claude.ai or Slack, and the developer wants Terraform to be the normal route for changes.

Claude Tag read-only mode fits this goal. It stops most changes made outside Terraform, though not every one, and it doesn't block the `anthropics/anthropic` provider, so applies continue to work. An organization owner turns it on, which means the developer has to ask one. The Claude Tag API is in beta and is available to Claude Enterprise organizations only.

If an outside edit to `enabled`, `instructions`, `model`, `environment_id` or `guest_policy` does happen, the next apply reverts it by restoring a declared setting or clearing an omitted one. A team that would sooner keep such edits lists the setting in `ignore_changes` instead.